Every night, a survey analyst's scheduled job runs Claude from the terminal to group free-text answers into themes. The job reads a list of experimental features from a config file, and she isn't sure whether to join the names into one string or add them one at a time in a loop.

The Claude Platform CLI accepts either approach through its `--beta` flag, which takes beta feature names. Joining gives one flag with commas between the names:

```bash
--beta feature1,feature2
```

Looping gives the flag once per name:

```bash
--beta feature1 --beta feature2
```

Both forms enable the two betas for the request, so she can pick whichever her script builds more easily. `feature1` and `feature2` are placeholders for the exact names given in each feature's documentation. These features are experimental and may have different rate limits or pricing.